**Lane bookings that don't need a moment's thought**

A bowling alley takes lane reservations by text message. Its assistant looks up free lanes with a tool, and the developer wants it to act without reasoning first. On Claude Sonnet 5.5 he sends `thinking: {"type": "disabled"}`, and the Claude API refuses it:

```text
To turn thinking off on this model, send "thinking": {"type": "between_tools"} instead of {"type": "disabled"}. The model does not think before responding. The short updates it writes between tool calls come back as thinking blocks.
```

Claude Sonnet 5.5 has its own thinking type for this goal, `between_tools`, which turns off up-front thinking. It must be paired with an effort level of `high` or below:

```json
{
  "thinking": {"type": "between_tools"},
  "output_config": {"effort": "high"}
}
```

His response parser should still expect thinking blocks, because Claude Sonnet 5.5 returns the short updates that it writes between tool calls in that form.